On the wiki of a subtitle-editing product sits a hand-copied table of throughput ceilings that nobody has checked in months. An engineer wants the internal dashboard to read current figures, both company-wide and for the production workspace.

Rate limit reports in the Claude Platform Admin API supply them. Python has one list for the organization and another that takes a workspace ID:

```python
client.beta.organization.rate_limits.list(model="claude-opus-5-6")
client.beta.organization.workspaces.rate_limits.list("wrkspc_...")
```

The optional filters are `model` and `group_type`. The first line narrows the organization's report to `claude-opus-5-6`, and calling `rate_limits.list()` with no arguments leaves it unfiltered. Both lists support pagination, so the dashboard should page through them like other Admin API list endpoints, which in Python means looping over the iterator instead of assuming a single response.